daily-check is the morning check of every client's ad accounts in the Whatagraph Marketing plugin for Claude. It compares yesterday against the recent average. According to the plugin's Claude marketplace listing, it also looks for spend moving without results, campaigns that stopped delivering, and cost per result that falls outside range. The plugin's playbooks work on the user's Whatagraph data.